**Briefing for a Kubernetes platform team: what Binder Gauntlet's Route B asks for**

Binder Gauntlet, the miniprotein binder design plugin in the anthropics/life-sciences repository, has a Route B in which a Claude Code session submits each GPU step as a batch job. On Kubernetes, four of its requirements involve the people who run the cluster.

**Access.** One namespace is needed, with an identity scoped to it. That identity creates, gets, lists, watches and deletes Jobs, Pods and PersistentVolumeClaims, reads `pods/log` and uses `pods/exec`. It has nothing cluster-wide and no node access. The cluster README offers this example Role, to be bound to a user or service account:

```yaml
kind: Role
apiVersion: rbac.authorization.k8s.io/v1
metadata: {name: binder-design, namespace: <your-namespace>}
rules:
  - {apiGroups: ["batch"], resources: ["jobs"], verbs: ["create", "get", "list", "watch", "patch", "delete"]}
  - {apiGroups: [""], resources: ["pods", "persistentvolumeclaims"], verbs: ["create", "get", "list", "watch", "patch", "delete"]}
  - {apiGroups: [""], resources: ["pods/log"], verbs: ["get"]}
  - {apiGroups: [""], resources: ["pods/exec"], verbs: ["create", "get"]}
```

It suffices on a default cluster. Check it against your admission policies, because some sites also require quotas, priority classes or pod-security labels on the namespace.

**Image.** Whoever administers the compute builds a container image, pullable from the namespace, holding the design tools from section 4 of the Binder Gauntlet guide, their weights, `bash` and `tar`. Weights go in at build time so that no job downloads anything. The user's `TOOLS.md` file records what went in and how each tool is called inside the image.

**GPU placement.** The user needs the GPU resource name that the device plugin advertises, which is `nvidia.com/gpu` unless you say otherwise, along with the GPU pool's node labels and taints. These become each Job's `nodeSelector` and `tolerations`, and they vary by cloud and by site.

**Quota.** The user should know the GPU quota. Jobs beyond it sit `Pending`, and that waiting time counts against a Job's deadline.